Inheriting a veterinary-supply distributor's internal order-notes assistant, a new developer finds a handover file saying that Anthropic approved the company. The status page he opens says otherwise, and he suspects a glitch.

Both can be true. On the Enterprise Frontier Safeguards (EFS, in beta) application's page in the Verification Portal, Anthropic's site for applying to programs, **Not eligible yet** has two possible meanings: Anthropic didn't approve the application, or an approval has ended. His next move depends on the rest of the page. If it says when the company can apply again, he waits until then and clicks **Apply again**. If it gives no such time, he clicks **Contact support**.